**Where the Messages API runs**

The Messages API is the part of Claude Platform that gives direct prompting access to Claude models. A client sends a list of messages and receives Claude's reply. It suits custom agent loops and work that needs fine-grained control, and its status is stable.

Seven platforms offer it:

1. Claude API
2. Amazon Bedrock
3. Amazon Bedrock (bedrock-runtime)
4. Claude Platform on AWS
5. Claude Models on Google Cloud (Anthropic managed)
6. Claude Models on Google Cloud (Google managed)
7. Microsoft Foundry

The list is easier to remember when grouped by provider. The Claude API stands alone. AWS accounts for three entries: the two Amazon Bedrock offerings and Claude Platform on AWS. Google Cloud accounts for two, which are told apart by whether they are Anthropic managed or Google managed. Microsoft contributes one, Microsoft Foundry. One plus three plus two plus one gives seven.

Model support does not split along these lines. All seven platforms share a single status for the Messages API, "Available", and that status covers all models. No Claude model is carved out as lacking Messages API support. A developer who learns the grouping above therefore has no table of exceptions to memorize: on each of the three AWS offerings, on both Google Cloud variants, on Microsoft Foundry and on the Claude API, the Messages API is available for all models.